The Ultra plan for Claude takes in existing Max 20x subscribers automatically. When Anthropic announced on October 30, 2026 that Max 20x was being renamed Ultra, it said that people on Max 20x move to Ultra with no price change. The switch happens on its own, and the subscriber's price stays what it was under the old name.